**Safety Cases API: how access is authorized on Google Cloud**

The Safety Cases API on Claude Models on Google Cloud (Anthropic managed) sits behind five compliance IAM permissions. Three concern cases: `complianceReviewCases.get`, `complianceReviewCases.list` and `complianceReviewCases.update`. One concerns notices, `complianceReviewNotices.list`, and one concerns items, `complianceReviewItems.get`. Their authorization spans every workspace in the organization rather than a single one. `roles/claude.admin` contains all five, whereas the predefined roles `roles/claude.user` and `roles/claude.viewer` contain none of them.